Before leaving a cleanup agent to run on a build server, an operations engineer writes broad rules that approve its tools in advance. He concludes that nothing can now stop for approval, and he considers deleting his approval callback.

That conclusion fails in the TypeScript Agent SDK. An allow rule, whether an `allowedTools` entry or a rule in a settings file, normally lets a call run without invoking the `canUseTool` permission callback. There is an exception: a set of actions that no permission mode auto-approves. An allow rule doesn't pre-approve those actions.

The SDK's permission evaluation determines which of them reach `canUseTool` and what happens to them in `dontAsk` and `auto` mode. The engineer should therefore keep a callback that returns a `PermissionResult`, rather than counting on his allow rules to cover every call.